Consultations with an advisor model lie on a task's critical path, the chain of steps that determines when the task finishes. An executor-advisor pairing therefore pays in latency for about one or two extra frontier-model calls per task. On Anthropic's internal agentic-coding benchmark, the August 2026 pairing of Claude Opus 5 with a Claude Fable 5.1 advisor averaged about two consultations per attempt. The pairing with Claude Opus 5.5 as executor requested 1.39 and received 1.35.